**Q: My marketplace.json works fine in Claude Code and pulls one plugin from npm. Will the same file work as a GitHub-synced marketplace for our Claude org?**

Not with the npm entry. GitHub-synced organization marketplaces on Claude Team and Enterprise plans accept a narrower set of `marketplace.json` source types than Claude Code does.

Supported are relative paths to plugin folders inside the marketplace repository, plus the `github`, `url`, and `git-subdir` types. The `npm`, `archive`, and `command` types are not supported.

A relative path is fully supported and is the simplest option. With the plugin's folder in the marketplace repository, the plugin's source looks like this:

```json
"source": "./plugins/my-plugin"
```